Which agents may a workflow use, and which agents may an agent delegate to? For Claude Managed Agents, the Anthropic Terraform provider answers each with a list inside the `multiagent_20261001` object of the agent's `multiagent` argument. The workflow list is `workflows.enabled.predefined_agents`, and the delegation list is `subagents.enabled.predefined_agents`. Both are written with identical nesting, with entries in place of `...`:

```hcl
multiagent = {
  multiagent_20261001 = {
    subagents = { enabled = { predefined_agents = [...] } }
    workflows = { enabled = { predefined_agents = [...] } }
  }
}
```